"What are we getting back for what we spend on Amazon ads, and what should we aim for?" Helen, the finance manager at a skincare company, hears two different ratios from the marketing team and wants both worked out and explained.

The ratios are ACoS (advertising cost of sales) and ROAS (return on ad spend). Amazon Ads Optimizer – Automations.app, a plugin in the Claude marketplace on claude.com, includes a skill for them called `amazon-ads-acos-roas`. As its listing describes it, the skill calculates and explains Amazon Ads ACoS, ROAS and contribution-based targets, which covers both halves of Helen's question. The calculation uses mature attributed sales, so those are the sales figures it works from. Helen can get the skill by choosing "Add to Claude" on the plugin's marketplace page.